**Design note: an MCP server behind a gateway**

This note covers a deployment on the Model Context Protocol (MCP) Streamable HTTP transport, protocol version 2026-07-28, where a gateway sits in front of the MCP server. Clients mirror tool parameters annotated with `x-mcp-header` into `Mcp-Param-{Name}` headers, and each component has duties toward those headers.

*Gateway.* An intermediate server that does not recognize an `Mcp-Param-{Name}` header MUST pass it along and otherwise ignore it, as the HTTP Semantics RFC requires. If the gateway needs to inspect a value, it MUST decode it when the value is Base64-encoded. Encoded values start with `=?base64?` and end with `?=`. The markers are case-sensitive and MUST appear in lowercase, so detection is an exact match.

*MCP server.* A request in which a recognized `Mcp-Param-{Name}` header contains invalid characters MUST be rejected. Any server that processes the message body MUST also verify that header values equal the corresponding body values, and it MUST decode an encoded `Mcp-Name` or `Mcp-Param-{Name}` before comparing. Comparing the raw header would wrongly fail every encoded value. A failed check MUST produce HTTP `400 Bad Request` with JSON-RPC error `-32020` (`HeaderMismatch`). This validation prevents a load balancer from routing on the header value while the server executes on a different body value.

*Ambiguous values.* A real argument might itself begin with `=?base64?` and end with `?=`. The client resolves this: it MUST Base64-encode any plain-ASCII value that matches the sentinel pattern. The argument `"=?base64?literal?="` therefore arrives as:

```text
Mcp-Param-Val: =?base64?PT9iYXNlNjQ/bGl0ZXJhbD89?=
```

Decoding that header recovers the literal string found in the body.